**Q: Historical analysis in the dcf-model skill: how many years, and which metrics?**

A: Three to five years. The dcf-model skill, in the model-builder plugin of Anthropic's financial-services repository, has Claude analyze and document five areas before projecting a discounted cash flow model. Revenue growth trends cover the compound annual growth rate (CAGR) and its drivers. Margin progression tracks gross, EBIT and free cash flow (FCF) margins. Capital intensity is depreciation and amortization (D&A) and CapEx as a percentage of revenue. Working capital efficiency is the change in net working capital (NWC) as a percentage of revenue growth. Return metrics are ROIC and ROE trends. Claude also creates summary tables of last-twelve-months (LTM) metrics: revenue, revenue growth, gross margin, EBIT margin, D&A %, CapEx % and FCF margin.